**Briefing: listing a public-data MCP app in the Claude connector directory**

*Scope.* This briefing is for a team whose remote MCP app (an MCP server with interactive in-chat widgets) serves public data drawn from an outside API. The requirements are those of the directory checklist in the `build-mcp-app` skill, which ships in the `mcp-server-dev` plugin in anthropics/claude-plugins-official.

*Auth.* The checklist considers authless operation, written `none`, valid for public-data servers. Any API keys for the upstream service are held by the server. Once the authless endpoint is public, the checklist refers developers to `abuse-protection.md` in the same skill, which covers rate limits and IP tiering.

*Describing the tools.* No tool is exempt from setting `annotations.title`. Beyond the title, tools carry whichever hints apply. A tool that fetches or searches sets `readOnlyHint: true`, and one that reaches an external system, as a call to the outside API does, sets `openWorldHint: true`. If the app has write tools, `destructiveHint` / `idempotentHint` are the hints for them.

*Tools only the widget uses.* An image fetcher or geometry fetcher that exists purely for the widget has to be kept out of Claude's tool list. The checklist's mechanism for this is `_meta.ui.visibility: ["app"]` on the helper tool.

*Links out of the widget.* When a widget sends the user to an external page, it uses `app.openLink`. The team also lists each origin under the connector's *Allowed link URIs*, so that the link opens without the confirm modal.